**Halfway through a long build I'd like to tell Claude "step 3 of 5 done." Is there a name for that kind of message?**

It's called a progress update. Async tools on the Claude Messages API name results by when you send them. The **first result** of a tool call is the one in the `user` message right after the call. A **late result** is any result for the same call that comes after that one.

A **progress update** is a late result that is also a running result, meaning a `tool_result` block with `status: "running"`, which leaves the call open. Your "step 3 of 5" note fits that definition. The running result you send when the build starts is the first result, so it isn't a progress update.